**`view_range` values**

`view_range` is an optional parameter of `view`, the Claude API memory tool command that shows the contents of a directory or a file. It applies to text-file views and takes a two-number array. `[start_line, end_line]` returns the lines in that span, and `[start_line, -1]` returns everything from `start_line` through the end of the file. This request asks your handler for lines 1 to 10:

```json
{
  "command": "view",
  "path": "/memories/notes.txt",
  "view_range": [1, 10]
}
```